Priya, an in-house litigator at a logistics company, oversees a dozen lawsuits, each run by an outside law firm. Every week she wants a status request to go to each firm, and she would like the drafts prepared for her.

The oc-status skill in the litigation-legal plugin, from Anthropic's GitHub repository anthropics/claude-for-legal, is built for this. OC stands for outside counsel. The skill generates weekly status-request email drafts to outside counsel across the active portfolio of matters. It writes one markdown draft per matter. When the Gmail MCP is available, it also creates Gmail drafts. The Gmail MCP is an integration server that Priya would configure in her own environment, since it is not bundled with the plugin.

She runs `/litigation-legal:oc-status`, reads each draft, and sends the ones she approves. The plugin treats every output as a draft for attorney review.